# How to provision the road trip planner quickstart

These steps set up the road trip planner, a Claude Managed Agents and Next.js quickstart in the anthropics/claude-quickstarts repository. They follow the project's CLAUDE.md, the file that instructs Claude when a user asks to set the app up, run it or debug it.

**1. Load the API reference.** Claude is told to invoke `/claude-api` first. It loads the Managed Agents API reference, covering agents, environments, sessions, events, vaults, credentials and webhooks. That reference is the source of truth for any SDK call, and field names are not to be guessed.

**2. Follow `skill.md` in order.** Claude walks the user through this file, which holds the key signups, the provisioning step and the debugging table.

**3. Run the setup script.** It needs ant 2.0 or later and `jq`.

```bash
./agents/setup.sh
```

The script first runs this command:

```bash
ant apply --yes agents environments vaults
```

From those directories it creates the environment, vault, reviewer and planner, and records their IDs in `claude-lock.json`, which `src/lib/resources.ts` reads. The script then adds the two vendor keys to the vault as credentials, skipping any that the vault already holds.

**4. Re-run after edits.** On a re-run, apply publishes file edits onto the same resources. The message `refusing to apply` means a resource was changed or archived in the Console. Claude should show the user the reason before reaching for `--force`.

**Warning.** The heredocs in `agents/setup.sh` are the only route by which secrets reach the vault. Never put a vendor key in a YAML or agent file, since `ant apply` sends those files whole, and never pass one as a CLI flag.